`GET /credentials` returns a Bundle's credentials as a paginated list in the Claude Tag API, a beta API for Claude Enterprise organizations only. Adding an ID, as in `GET /credentials/{credential_id}`, narrows the result to a single credential. On the path without an ID, `POST /credentials` adds a credential and responds with the credential it added. All three paths follow `https://api.anthropic.com/v1/organizations/claude_tag/bundles/{bundle_id}`.